A bioinformatics researcher, Hyun-woo, is writing her first Claude Code shortcut and has found a table of optional settings for the top of the file. She wonders whether all of them must be filled in before anything works.

Those settings are the slash command's YAML frontmatter, and the command-development skill in Anthropic's plugin-dev toolkit advises starting minimal, with just `description`:

```markdown
---
description: Brief description
---
```

Further fields are added as needed. One is `allowed-tools`, which restricts tool access. When the command takes arguments, the skill says to document them with `argument-hint`. A fuller block then looks like this:

```markdown
---
description: Brief description
argument-hint: [arg1] [arg2]
allowed-tools: Read, Bash(git:*)
---
```

Hyun-woo can begin with the one-field version and add a line when her command calls for it.